# Empty search results in Claude Code on Alpine

When Claude Code can't find files, or its searches come back empty, check whether the machine is an Alpine/musl system. Claude Code includes its own ripgrep binary, which spares most users a separate install, but that binary can fail on these systems. Install a system ripgrep with `apk add ripgrep`, and then point Claude at it in place of the bundled one. The switch that does so is this setting:

```
USE_BUILTIN_RIPGREP=0
```